# Comparison: Workspace members and service account workspace members in the Claude API

The Claude API's beta organization endpoints have two parallel sets of membership calls for a workspace. One set handles workspace members, identified by `user_id`. The other handles service account workspace members, identified by `service_account_id`. Each set offers five operations, and every path in the table follows the prefix `/v1/organizations/workspaces/{workspace_id}`.

| Operation | Method | Workspace member path | Service account member path |
|---|---|---|---|
| List | `GET` | `/members` | `/service_accounts` |
| Create | `POST` | `/members` | `/service_accounts` |
| Get | `GET` | `/members/{user_id}` | `/service_accounts/{service_account_id}` |
| Update | `POST` | `/members/{user_id}` | `/service_accounts/{service_account_id}` |
| Delete | `DELETE` | `/members/{user_id}` | `/service_accounts/{service_account_id}` |

## What the two sets share

Both follow one pattern. A `GET` on the collection path lists the members, and a `POST` on that path creates one. Once an identifier is appended, `GET` retrieves that single member, `POST` updates it and `DELETE` deletes it. The meaning of `POST` therefore depends on the path: it creates on the collection and updates on the individual resource.

## What is specific to service accounts

Each of the five service account endpoints requires an OAuth access token carrying the `org:admin` scope. Admin API keys are not accepted on any of them, including the two `GET` calls. A caller obtains the token from a workload identity federation rule or from this command:

```
ant auth login --scope org:admin
```